A real-estate research agent saves one note per property listing. After months of smooth operation, saving notes for new listings starts failing, both from the backend import script and from the agent itself. Older notes still open and accept edits, which puzzles the developer.

That pattern points to a full store. Claude Managed Agents memory stores (beta), which persist agent notes across sessions, each hold at most 10,000 memories. When a store hits that number, writes to new memories fail through both routes: direct `POST /v1/memory_stores/{memory_store_id}/memories` calls, as the import script makes, and the agent's file writes to unmapped paths. Existing memories stay readable and editable, which explains why old listings behave normally.

To recover, she can delete stale or redundant memories, or attach a fresh store for new content and keep the full one attached with `read_only` access.